# Version reference: plugin behaviors that differ on older Claude Code releases

Three plugin behaviors depend on the Claude Code version.

## `claude plugin validate` and `.mcp.json`

A plugin can define MCP servers in a `.mcp.json` file. Run `claude plugin validate` from the shell on the plugin directory, and it reports a server entry that fails the schema as an error, with no need to load the plugin. Before v2.1.281, the command didn't check `.mcp.json`.

## `--plugin-dir` aimed at a marketplace root

A marketplace is a catalog of plugins. When `claude --plugin-dir` is given a marketplace root, Claude Code doesn't read `marketplace.json`. The plugins under `plugins/` stay unloaded, and no error is shown. Before v2.1.281, the marketplace root loaded as one empty plugin that took the directory's name. Point the flag at the plugin itself:

```shell
claude --plugin-dir ./my-marketplace/plugins/my-plugin
```

## `commands path not found` on a synced plugin

Before v2.1.299, the message `commands path not found` could appear at startup on a row labeled with a tag such as `synced[0]`. Such a row belongs to a plugin synced from claude.ai. The trigger was another Claude Code session on the same machine, which had updated the plugin moments earlier and moved its files. Restarting Claude Code loads the plugin. Updating to v2.1.299 or later keeps the message from appearing for this reason.

| Version | Behavior before it |
|---|---|
| v2.1.281 | `claude plugin validate` didn't check `.mcp.json` |
| v2.1.281 | A marketplace root loaded as one empty plugin |
| v2.1.299 | A synced plugin could show `commands path not found` at startup |